Reading the activity log of a genealogy research agent, its developer looks for a special recall step and finds none. The agent simply ran `grep` on a directory and located last month's notes on a family surname. She wonders whether something was misconfigured.

Nothing was. Claude Managed Agents memory stores (public beta) are persistent collections of text documents that appear to the agent as ordinary files. Each store attached to a session shows up in the container at `/mnt/memory/<store-name>/`. On cloud sandboxes that directory is a FUSE mount, and on self-hosted sandboxes it is a synced local copy at the same path.

There are no dedicated memory tools. The agent works on the directory with the standard file tools: `bash`, `read`, `write`, `edit`, `glob` and `grep`. Finding an earlier note is a file search, and saving a new finding, where access is `"read_write"`, is a file write.